**Q: Do I need to clone my agent definition for every customer so their logins stay separate? It feels wasteful, but I can't see another way in Claude Managed Agents.**

Cloning isn't necessary. In Claude Managed Agents (beta), third-party credentials live in vaults, each of which collects the credentials of one end user, and the vault reference is a parameter you supply when creating a session. One `agent` resource can therefore represent your product, while each `session` resource is where an individual user comes in, by way of that user's vault ID.

This arrangement also answers the attribution question. Since the session references a particular user's vault, you don't lose track of which end user the agent was acting for.